**Q: I'm reading about the Claude Code Security Reviewer Action for the first time. It already scans for SQL injection, XSS and so on, so why does it offer a way to add my own categories at all?**

The documentation for the Claude Code Security Reviewer Action (`anthropics/claude-code-security-review`) explains that the default scan covers common vulnerability categories, while organizations often have security concerns of their own. It names four things those concerns tend to come from:

- the technology stack, such as GraphQL, gRPC or specific cloud providers
- compliance requirements, such as GDPR, HIPAA and PCI DSS
- industry-specific vulnerabilities, as in financial services and healthcare
- custom frameworks and libraries

The `custom-security-scan-instructions` input exists so that a team can extend the security categories Claude checks for with concerns like these.